**Sequence: from initialization to the first rendered video in the Zoom Video SDK for Web**

The Zoom plugin's video-sdk/web skill, in Anthropic's knowledge-work-plugins repository, warns that the Zoom Video SDK for Web has a strict lifecycle and that violating it causes silent failures.

**First, create and initialize.** The client comes from `ZoomVideo.createClient()`. An app that wants WebRTC mode, which the skill describes as direct peer-to-peer streaming with HD video support, turns it on here:

```javascript
await client.init('en-US', 'Global', { patchJsMedia: true, webrtc: true });
```

**Second, join.** The skill's example places `client.join(topic, signature, userName, password)` inside try/catch and tests `error.reason?.includes()` for three strings. A match on `'signature'` leads to regenerating the signature and retrying, `'Session'` leads to showing "Waiting for host..." and polling, and `'Permission'` leads to guiding the user to enable permissions.

**Third, get the media stream.** `client.getMediaStream()` works only after the join and covers video, audio, screen share and devices. The same client supplies the other feature clients: `getChatClient()` for messages, `getCommandClient()` for custom commands such as reactions, `getRecordingClient()` for cloud recording, `getLiveTranscriptionClient()` for live captions, `getLiveStreamClient()` for RTMP streaming, `getSubsessionClient()` for breakout rooms and `getWhiteboardClient()` for the collaborative whiteboard.

**Fourth, render.** `attachVideo()` takes a quality value and returns an element to append:

```javascript
import { VideoQuality } from '@zoom/videosdk';

const element = await stream.attachVideo(userId, VideoQuality.Video_360P);
container.appendChild(element);
```

`Video_360P` has the value 2 and is the skill's recommendation for most cases. Below it are `Video_90P` (0) and `Video_180P` (1), and above it are `Video_720P` (3) and `Video_1080P` (4).